After a subagent finishes in Claude Code, the user may be asked about a command that was blocked during that subagent's work. The condition is a direct connection to Anthropic. This follow-up question belongs to auto mode, and Anthropic listed it among the improvements in version 2.1.349, which extended auto mode's asking to cover commands blocked in subagents.